`"messages": []` on a continue request is how a paused turn picks up again on a Claude message thread (Messages API beta, header `message-threads-2026-08-12`, which keeps the conversation on the server). Use it after a `pause_turn` response, with that response's `id` as `previous_message_id`:

```json
{
  "thread": {"type": "continue", "previous_message_id": "<paused response id>"},
  "messages": []
}
```

The snippet shows only the two fields involved. Hold back any new `user` message for as long as the turn is paused.